**Our company has several organizations linked under one parent. Do I have to query each one separately and add up the spend myself?**

You don't. Create a key with the `read:analytics` scope at the parent organization level, and both the usage and cost endpoints of the beta Usage and Cost Analytics API will report across the child organizations, meaning the ones linked beneath the parent. Unless you say otherwise, every row is a sum over those children.

Two parameters adjust this, and only a parent organization's key may use them:

- `group_by[]=organization_id` breaks the report out so that each child has rows of its own.
- `organization_ids[]` narrows the report to the children whose IDs you pass.

Check the IDs you put in `organization_ids[]`: one that doesn't belong to a child of the parent matches nothing.